Premium seats are the paid seat type on the Claude Team plan for scientists, the discounted Claude Team subscription for verified academic and non-profit research groups. They add five times more usage and higher limits for long-running analyses. These additions come on top of what every seat has, which is everything in Claude Team, including Claude Science, Claude Code, and Claude Cowork.